`ZoomMtg` is the identifier used by Client View in the Zoom Meeting SDK for web, and Client View examples often show breakout room API methods on it. The partner-built Zoom plugin for Claude, in Anthropic's knowledge-work-plugins repository, notes this in its Component View breakout rooms reference and adds a warning: "don't assume parity". A method that appears on `ZoomMtg` cannot be taken to exist in Component View, which uses `ZoomMtgEmbedded`, so the needed API has to be confirmed for the specific view in use.